In a local Claude Code session started from Claude Desktop, requests to hosts that aren't in `NO_PROXY` all go through one proxy, although gRPC telemetry may connect directly. That address is the HTTP or HTTPS proxy, if any, for the host to which the session sends model requests. By default it comes from the proxy settings that Claude Desktop reads for itself, such as the operating system's settings or a PAC (proxy auto-config) file.